Marcus keeps the firewall allowlist for a robotics startup and likes it short. The deny log fills with attempts to reach a Datadog address from some machines running Claude Code, but not from others.

The address is `http-intake.logs.us5.datadoghq.com`, where Claude Code sends operational telemetry events. It sends them only when the CLI uses the Anthropic API or an LLM gateway at `ANTHROPIC_BASE_URL`. When the CLI is configured for Amazon Bedrock, Google Cloud's Agent Platform, or Microsoft Foundry, the events are not sent, which explains why the startup's Bedrock machines are quiet.

This traffic is optional. Marcus can allowlist the host, or he can disable the telemetry with `DISABLE_TELEMETRY` or `DO_NOT_TRACK`. Claude Code reads variables exported in a shell once at startup, so sessions that are already running don't pick up the change until they are relaunched.